An outside consultant is setting up the books for a crypto organization and has to decide how its transactions map to accounting entries in the ERP. She wants a proposal she can review before anything goes live.

In the TRES Finance plugin for Claude Code, the `tres-erp-rule-suggestions` skill guides users through creating ERP accounting rules for crypto organizations. It fetches wallets, the chart of accounts, existing rules and transaction profiles via the TRES MCP. From these it proposes a layered rule set with inventory, behavioral and fee/gain-loss layers, aligned to the organization's cost basis mode. The skill applies the rule set via `upsertRule` only after approval, so the consultant reviews the proposal first.